# Briefing: Script-Writing Conventions in the webapp-testing Skill

**Subject.** The webapp-testing skill, found at `skills/webapp-testing/SKILL.md` in Anthropic's anthropics/skills GitHub repository, is a Playwright-based toolkit for interacting with and testing local web applications. With it, Claude can verify frontend functionality, debug UI behavior, capture browser screenshots and view browser logs.

**Browser handling.** Chromium is always to be launched in headless mode, written in the skill's example as `p.chromium.launch(headless=True)`. Synchronous scripts use `sync_playwright()`. Once a script has finished its work, the browser is always closed.

**Selectors and waits.** Selectors are the expressions that identify elements on a page, and the skill's best practices ask for descriptive ones: `text=`, `role=`, CSS selectors or IDs. Scripts should also include appropriate waits, using either `page.wait_for_selector()` or `page.wait_for_timeout()`.

**Finding selectors in static HTML.** When the task concerns static HTML, the skill's decision tree has Claude read the HTML file directly, identify selectors in it and write a Playwright script around them. A fallback covers the case where this fails or proves incomplete: the page is then handled as a dynamic web app.

**Reference scripts.** The skill's `examples/` folder holds three files that show common patterns. For local HTML, `static_html_automation.py` shows the use of file:// URLs. For finding what a page offers, `element_discovery.py` discovers buttons, links and inputs. For browser output, `console_logging.py` captures console logs while automation runs.